**Giving Claude clear guidance on how to call a tool**

Models that support programmatic tool calling on the Claude API, `claude-opus-5-6` among them, get clearer guidance when a tool has one calling route: directly, or from a script in the code execution container. Decide which route suits each tool and put only that one in its `allowed_callers` field. The code route requires code execution tool version `code_execution_20260120` or later. Either of the first two lines below is the recommended form, and the third is permitted but less clear:

```text
"allowed_callers": ["direct"]
"allowed_callers": ["code_execution_20260120"]
"allowed_callers": ["direct", "code_execution_20260120"]
```